To learn which passages get referenced most, the team behind a staff training portal logs every source reference into a table with generic `start` and `end` columns. Their Python mapper was written for plain text handouts and breaks on other materials.

In the Claude API citations feature, a citation's `type` determines what its location fields are called. `char_location`, used for plain text, has `start_char_index` and `end_char_index`. `page_location`, used for PDFs, has `start_page_number` and `end_page_number`. `content_block_location`, used for custom content documents made of developer-supplied blocks, has `start_block_index` and `end_block_index`.

```python
FIELDS = {
    "char_location": ("start_char_index", "end_char_index"),
    "page_location": ("start_page_number", "end_page_number"),
    "content_block_location": ("start_block_index", "end_block_index"),
}
start_key, end_key = FIELDS[citation["type"]]
```

The table should keep `type` as a column too. Character and block positions are 0-indexed, page numbers are 1-indexed, and all end values are exclusive.